Two requests to the same Claude model with identical tools can carry different amounts of automatic system prompt overhead. On Claude Sonnet 4.6 the amount is either 497 or 589 tokens, and every model with two listed figures shows a gap in the same direction. The smaller figure goes with `auto` or `none`, the larger with `any` or `tool`. The Claude API parameter that takes these values is `tool_choice`.